**Habit tells me every tracing option goes under the `traces:` key. So `tracer_provider:` lives in there too when I build an Anthropic client in Ruby, right?**

No, the two options sit at different depths. Within the `open_telemetry:` hash that the Anthropic Ruby SDK's `Anthropic::Client.new` accepts, `tracer_provider:` is a top-level key and a sibling of `traces:`. The option that goes one level down, inside `traces:`, is `content_mode:`. Spread over several lines, the nesting is easier to see:

```ruby
client = Anthropic::Client.new(
  open_telemetry: {
    tracer_provider: OpenTelemetry.tracer_provider,
    traces: {content_mode: :content}
  }
)
```

Read it from the outside in: `open_telemetry:` holds the OpenTelemetry tracer provider and a `traces:` hash, and that inner hash holds the content mode, written here as the Ruby symbol `:content`.